**Can a Claude skill's frontmatter hold lists and such, or only plain text? And how long can the description run?**

It isn't limited to plain text. The security notes in Anthropic's Complete Guide to Building Skills for Claude allow any standard YAML type in a skill's frontmatter: strings, numbers, booleans, lists and objects. Custom metadata fields are permitted as well. The guide's own example puts a list inside the metadata block:

```yaml
metadata:
  category: productivity
  tags: [project-management, automation]
```

As for length, long descriptions are allowed up to 1024 characters. That limit applies to the required description field, which says what the skill does and when to use it.